Automating the meeting lifecycle and then letting agents answer questions from summaries needs two Zoom plugin skills, `zoom-rest-api` and `zoom-mcp`. Simpler requests need only one: a nightly job that creates meetings and syncs metrics to BI (business intelligence) belongs with `zoom-rest-api`, and an assistant that searches meeting content and fetches transcripts belongs with `zoom-mcp`. These three pairings are the typical routing examples in "APIs vs MCP Routing", a guide in the Zoom plugin in Anthropic's knowledge-work-plugins repository.